**A sure tone is weak evidence**

A home gardener had a rule of thumb for advice from an AI model: if the answer sounded certain, he acted on it, and if it hedged, he looked further. After a firmly worded planting tip turned out wrong, he wondered whether the rule held up.

Claude Academy's course on AI capabilities and limitations describes why it is shaky. An AI model's stated confidence is only loosely calibrated to its actual reliability, which means that how sure it sounds does not closely track how likely it is to be right. The course counts this among the fingerprints left by fine-tuning, the training stage that draws on human judgments about good responses, and says it appears in every AI model. The gardener's rule sorts answers by tone, and tone is only a loose guide to accuracy.